# Troubleshooting: worktree folders in Claude Desktop SSH remote sessions

These entries cover remote sessions that a user starts in Claude Desktop with **Worktree** turned on, where the Claude Code engine runs on an SSH host.

## The session doesn't start

On a Linux host with Claude Desktop 18.57950.1 or later, the default is to run the host's `WorktreeCreate` hook and work in the folder it creates. No session starts when that hook fails, so look for an error in the hook on the host.

## The `WorktreeCreate` hook never runs

Confirm the version and the Linux host first. Then check whether one of these known cases applies, bearing in mind that there can be others:

1. The project's `.claude/settings.json` is where the hook comes from.
2. The device is configured through the Enterprise Admin Console.
3. Inference goes through the Claude API as the provider.
4. Code sessions receive `code` settings from a Claude apps gateway.

## The folder remains after the session was deleted

The host's `WorktreeRemove` hook can delete a folder that `WorktreeCreate` created, but Claude Desktop calls it only under certain conditions. Ask these questions:

- **Which version is installed?** Running the hook when a user deletes a session needs Claude Desktop 19.28495.1 or later.
- **Is there uncommitted work?** For a Git worktree with uncommitted changes, Claude Desktop leaves the hook unrun.
- **Who deleted the session?** Automatic deletion never triggers `WorktreeRemove`.